**`/compact` with custom instructions in Claude Code**

`/compact` accepts instructions that tell Claude what to preserve when Claude Code summarizes the conversation, a process called compaction:

```text
/compact Focus on code samples and API usage
```

Compaction behavior can also be customized in the CLAUDE.md file at the root of the project. An example entry uses a heading followed by a plain-language request:

```markdown
# Compact instructions

When you are using compact, please focus on test output and code changes
```